An operations manager at a property firm would like her Slack assistant to check with a human before running commands, and she asks why it currently never does. The Slack bridge for Claude Managed Agents in Anthropic's claude-quickstarts repository has no approval surface, meaning no place where someone can confirm a tool call. For that reason `agents/slack-assistant.md` sets this on the toolset:

```yaml
permission_policy: {type: always_allow}
```

A tool set to `always_ask` would idle the session with `stop_reason: requires_action`, waiting on a confirmation that nobody can supply. Changing the policy alone would therefore stall the agent. The quickstart's guide describes the order that works: add an approval flow, such as a Slack button that sends `user.tool_confirmation`, and then switch the risky tools back to `always_ask`.